After months of screening experiments, a master's student named Yuto has a list of genes that look interesting for his disease model. His supervisor's first question is predictable: how many of these are already backed by outside evidence, and how do they stack up? Yuto had planned to look each one up by hand.

A quicker route is the Open Targets connector for Claude, which is meant for academic researchers at all levels, students included. It lets researchers contrast their own data against existing data in the Open Targets Platform, a tool that scores associations between drug targets and diseases. For a list of targets that he generated himself, Yuto can view the association evidence and the prioritization analyses. He connects Open Targets under Settings > Connectors in Claude, shares his gene list and asks about the evidence.